A routine social-history line or a passing mention does not earn a place on an outpatient claim. Nicotine dependence (F17.x), alcohol use (F10.x), long-term medication (Z79.x), device/stent status (Z95.x) and counseling (Z71.x) are coded only when that item was a substantial focus of the visit. This handling of status, lifestyle and counseling codes is specified by the icd10-cm-skill, the ICD-10-CM diagnosis-coding skill in Anthropic's Claude for Healthcare plugin.